# Briefing: scheduled Managed Agents with no host process

Among the Claude Managed Agents quickstarts in Anthropic's claude-quickstarts repository, `daily-brief/` and `sentry/` run on a schedule with no host process. Each uses a cron deployment to start its sessions and a vault to hold credentials.

**What `daily-brief/` does.** Every weekday morning it posts one short brief to Slack, drawn from your Slack channels and GitHub pull requests. It has six resources: an agent, an environment, two memory stores, a vault and a cron deployment. All six are files applied with `ant apply`, which reduces setup to one script plus two vault credentials.

**How it copes unattended.** The run steps are written to fail well. Each source has its own bookmark in place of "the last 24 hours". A ledger guards against repeats. When a source could not be read, it is reported as unreadable and not as a quiet day. Preferences sit in a read-only store that the agent re-reads on every run, and the Slack token is a vault credential that the sandbox never sees.

**What `sentry/` does.** A deployment starts a triage session on a cron expression. The agent pulls the last 24 hours of issues through Sentry's hosted MCP server, asks Seer for root-cause analysis where it is available, and writes a report ranked by user impact.

**How `sentry/` authenticates.** Setup runs inside Claude Code with Sentry's Agent Plugin, which picks the org and project. A browser OAuth grant lands in a vault as a refreshable `mcp_oauth` credential. Anthropic injects that credential on the MCP connection and refreshes it, so the sandbox never holds a token.